**Two key constraints: `allowedProtectionLevels` and `restrictCmekCryptoKeyProjects`**

`constraints/cloudkms.allowedProtectionLevels` and `constraints/gcp.restrictCmekCryptoKeyProjects` are the Google Cloud organization policies that concern the encryption key in customer-owned storage for Enterprise Frontier Safeguards (EFS, in beta). The first has to allow `HSM`. The second has to allow the project that holds the bucket. Both matter because the Terraform file from the Claude Console creates an `HSM` Cloud KMS key and uses it to encrypt the bucket.